"Retired" on a Claude model means that it may still be available on other cloud platforms, and the exceptions differ by model. Claude Opus 4.1 has two: Bedrock and Claude Models on Google Cloud (Google managed). Claude Opus 4 and Claude Sonnet 4 each have one, Claude Models on Google Cloud (Google managed). Claude Sonnet 4.5 has one as well, Amazon Bedrock (bedrock-runtime). Where possible, developers should default to the latest Claude models.